Skills, documents of instructions and domain knowledge that Claude loads on demand, suit any domain where Claude gives generic outputs despite a more expansive understanding, Anthropic's authors argued on November 12, 2025. Their view was that language models often can do more than they express by default. Claude has strong design understanding, they wrote, but distributional convergence, the pull toward high-probability patterns in training data, obscures it without guidance. The method has four steps: identify convergent defaults, provide concrete alternatives, structure guidance at the right altitude, and make it reusable through Skills.